**Building an Activity Feed for Memory Stores and Environments**

An internal dashboard is to show four kinds of Claude Managed Agents activity: new memory stores, edits to individual memories, changes to environments, and work items in a self-hosted environment. The developer hopes to feed all four from webhooks, the signed POSTs that Anthropic sends to a registered HTTPS endpoint. Two of the four can be.

| Dashboard row | Webhook coverage |
|---|---|
| Store created, archived or deleted | `memory_store.created`, `memory_store.archived`, `memory_store.deleted` |
| A memory was edited | None |
| Environment changed | `environment.created`, `environment.updated`, `environment.archived`, `environment.deleted` |
| Self-hosted work item activity | None |

For the memory row, there is no `memory_store.updated` to subscribe to, and its absence is deliberate. Neither individual memories nor memory versions emit webhook events of any kind. Even deleting a store produces only `memory_store.deleted`, although the deletion cascades to its memories and versions. The way to track per-memory changes is to poll the memory-versions endpoints, so the dashboard needs a polling job for that row.

The work-item row has the same gap: an environment's self-hosted work items send no webhook events, and subscribing to the `environment.*` types does not change that.

The two covered rows begin filling only from the moment of subscription. Delivery goes to endpoints that are subscribed to a type when the event is emitted. If a memory store was created last week while nothing was subscribed to `memory_store.created`, that event was never delivered, and subscribing today will not backfill it. The developer should add the types in the Console (Manage -> Webhooks) before they are needed and load earlier history by listing the resources.